**Running a specific plugin skill on demand**

A skill stored in a plugin's `skills/` directory can run in two ways during a Claude Agent SDK session. Left alone, Claude uses it autonomously when it is relevant to the work. An application that wants one particular skill to run can ask for it explicitly instead, in TypeScript or Python, by making the prompt a slash followed by the plugin name, a colon and the skill name. For a greeting skill in `my-plugin`, that prompt is `/my-plugin:greet`; the general pattern is `/plugin-name:skill-name`.